A digital signage company checks captures from its screens for layout mistakes and wants to know whether sending 4K versions to Claude gains anything. The answer depends on the model's resolution tier. Claude 4.7 and later models are high-resolution, and all other models are standard.

| Sent | Standard tier | High-resolution tier |
| --- | --- | --- |
| 1920x1080 px | 1456x819 px, 1,560 tokens | not resized, 2,691 tokens |
| 2000x1500 px | 1269x952 px, 1,564 tokens | not resized, 3,888 tokens |
| 3840x2160 px | 1456x819 px, 1,560 tokens | 2576x1449 px, 4,784 tokens |

Tokens here are visual tokens, each a 28×28-pixel patch. On a standard model such as Claude Haiku 4.5, the 1080p and 4K captures shrink to the same size and cost the same. On a high-resolution model such as Claude Opus 5.6, the 4K capture is still reduced, but it keeps more pixels and uses the tier's maximum of 4,784 tokens.